Aisha, the Primary Owner of an Enterprise organization, plans to draft team-specific Claude Code rules on a Sunday for fear that half-finished work will reach developers mid-sprint.

She can do it on a weekday. Group configurations in Claude Code server-managed settings aren't delivered until the mode is switched, and members keep receiving the organization-wide configuration until then. Aisha can add configurations, set the **Everyone else** catch-all for members who match no group configuration, rank the groups and test with **Check effective settings** first.

When everything is ready, she clicks **Switch to group-based configurations** in the banner at the top of **Organization settings > Claude Code > Managed settings** on claude.ai and confirms. Members receive their configurations within about an hour, except for keys that apply only at the next launch of Claude Code. Organizations with HIPAA enabled can't use group configurations yet.